A chess coaching service sends Claude requests from C#, and its developer now wants to hand the model a tool that exists only in beta. His earlier tool lists wrapped each entry in `ToolUnion`, as in `new ToolUnion(new MemoryTool20250818())`, and he expects to reuse that habit.

That wrapper goes with the non-beta `client.Messages` path. On the beta endpoint of Anthropic's C# SDK, `client.Beta.Messages.Create`, the `Tools` property takes an array of `BetaToolUnion`:

```csharp
using Anthropic.Models.Beta.Messages;

var response = await client.Beta.Messages.Create(new MessageCreateParams
{
    Model = "claude-opus-5-6",
    MaxTokens = 4096,
    Betas = ["<beta-flag>"],
    Messages = [ new BetaUserMessageParam { Content = "Review this opening." } ],
    Tools = new BetaToolUnion[] { new BetaSomeTool { ... } },
});
```

This is a pattern with blanks to fill. `BetaSomeTool` stands for the specific beta tool class, `{ ... }` for that class's properties, and `<beta-flag>` for the feature's flag. The advisor tool's class, `BetaAdvisorTool20260301`, is one example of a beta tool class.